**I ran a policy-monitor sweep in ai-governance-legal and `Last policy sweep` didn't change. Is that a bug?**

No, it is intended. The policy-monitor skill in Anthropic's claude-for-legal repository tells Claude not to update `Last policy sweep` or `gaps_found` until a human acknowledges the results with "sweep acknowledged," "results reviewed," or an equivalent. The skill's reasoning is that an earlier stamp would let an unreviewed sweep silently roll forward and suppress the next sweep's attention to the same gaps. After acknowledgment, two fields in the plugin's CLAUDE.md config are updated:

```
Last policy sweep: [date of acknowledgment]
gaps_found: [N]
```

The date is the day of acknowledgment, and N is the number of REQUIRED plus ADVISABLE gaps, the skill's two gap classes, found in that sweep.